# Worked example: which edits recompile a structured outputs grammar on Claude Haiku 5.5

With structured outputs on Claude Haiku 5.5, Claude Mythos Preview and other models numbered 5.5 or lower, the Claude API turns each JSON schema into a grammar and caches the result. Suppose a contact extractor sends this schema in requests that also use tools:

```json
{
  "type": "object",
  "properties": {
    "name": { "type": "string" },
    "email": { "type": "string", "description": "Contact email" }
  },
  "required": ["name", "email"],
  "additionalProperties": false
}
```

**Monday, 09:00.** The schema is used for the first time. This request has additional latency because the grammar must compile.

**Monday, 15:00.** Nothing has changed, and the last use was six hours ago. The cached grammar lasts 24 hours from last use, so this request is much faster.

**Tuesday, 10:00.** A developer rewrites the `description` of `email` as "Work email address." Nineteen hours have passed since the last use, and an edit confined to `description` fields doesn't invalidate the cache. The request reuses the grammar.

**Tuesday, 11:00.** The developer adds `"age": { "type": "integer" }` to `properties`. The schema's structure is now different, which invalidates the grammar cache, and the new schema has to compile.

**Tuesday, 12:00.** The schema stays as it is, but another tool joins the request. Since the request combines structured outputs with tool use, the changed set of tools invalidates the grammar cache as well.